An SSH remote session in Claude Desktop stays tied to an organization's launcher if that launcher started it. The same holds when the launcher started the earlier session that this one was made from. To keep such a session going, an administrator makes sure that `claudeCodeProcessWrapperEnabled` is turned on and that the remote host continues to name the launcher, which starts Claude Code there. The card that reports this dependency is titled "This session needs your organization's launcher".